A ski-rental booking assistant was prototyped on `claude-opus-5-6`, and its developer now wants to try `claude-haiku-5-5` and the older `claude-sonnet-4-6` with the same saved persona and tools. He wonders whether the dated opt-in string on his requests changes with the model, or whether an older model lets him drop it.

The string stays, unchanged. The saved persona is an agent configuration in Claude Managed Agents, a reusable, versioned resource that bundles the model, system prompt, tools, MCP servers and skills. Agent configurations are in beta on every model, and they have one required beta header:

```text
managed-agents-2026-04-01
```

A beta header gives access to experimental features and new model capabilities before they join the standard API. Since the beta status belongs to the feature, he changes only the agent's `model` field between trials and keeps sending `managed-agents-2026-04-01` for all three models.